**Development Partner Program for organizations on invoice billing**

The Development Partner Program, Anthropic's optional program for sharing Claude Code sessions to improve its services and train models, has no self-serve enrollment for organizations on invoice billing. These organizations do not see the option to join in their settings. An invoice-billed organization should contact its Anthropic account executive to find out whether it is eligible for the program.